**Sandbox mode in Claude Code**

A sandbox mode sets how often Claude Code asks you to approve sandboxed commands. Bash sandboxing offers two of them, labeled in the `/sandbox` panel as "Sandbox commands, with regular permissions" and "Sandbox commands, with auto-allow". The choice doesn't change what the sandbox restricts. Both modes apply the same limits on where Claude's shell commands can write and which websites and servers they can connect to.